**Holding a Claude account and a Claude Console account together**

A Claude account and a Claude Console account can both belong to one person at the same time. The Claude account is the one tied to a free, Pro, Max, Team, or Enterprise plan, while the Console account is the one that gives access to the Claude API. Anthropic allows both to be registered under a single email address. Sharing an address does not merge them, because each account operates independently of the other.